A new chat with no project and nothing attached can resume a paused RFQ or a supplier sourcing event in Claude for Manufacturing, provided the artifact tools exist; this holds for both Cowork and Claude Code. What carries over is the dashboard URLs (`## Dashboards`), the paused RFQ lines (`## Open inquiries`) and the supplier tracker (`## Sourcing events`). Intake forms are kept as `inquiries/<customer-slug>-<rfq_reference>.intake.txt`, bid records as `sourcing/<event-id>/<supplier-slug>.bid.txt` and selection records as `decision.txt`. All of it lives on one private page, whose readable view omits prices and lists references and states. That page is titled `Open work: <company>`.